**Q: Am I right that `/history` in Abo Fles gives the same information as the Agents card, just as text?**

Yes. The Claude marketplace listing for the Abo Fles plugin describes `/history` as "the pane's Agents card as text". The command prints one line per agent of the current session. Each line carries the time, the side (the agent's role in the plugin, such as Analyse, Verify or Approve), the status, the confidence, the model and effort, the tokens, the dollars and the amount saved. A totals line comes with the per-agent lines. That makes `/history` the command for seeing, agent by agent, which model and effort ran and what each one cost.